`CONNECT` restrictions and default privileges on the current PostgreSQL database have to be repeated on the second database that a self-hosted Claude Managed Agents restore creates to hold the backup. Any PostgreSQL role can connect to a new database and read its live session text. If the current database restricts `CONNECT` or has default privileges, apply the same settings right after creating the second one.